An administrator who needs to get an organization's Claude workspace set up, add seats to it, or manage Claude organization-wide can find help articles on those three tasks gathered in one place. That place is the Claude Help Center at support.claude.com, where the collection devoted to this work carries the title "Team and Enterprise plans", after the two plans that it covers.